**Q: Autocomplete shows no `Model` constant for the Claude model I want in the Java SDK. Does that mean I have to wait for a library release?**

There's no need to wait. The typed `Model.*` constants in the Anthropic Java SDK trail behind model launches, but the `MessageCreateParams` builder also has a `.model(String)` overload that accepts every model id. Pass the id as text, here for Claude Opus 5.6:

```java
import com.anthropic.models.messages.MessageCreateParams;

MessageCreateParams params = MessageCreateParams.builder()
    .model("claude-opus-5-6")
    .maxTokens(16000L)
    .addUserMessage("What is the capital of France?")
    .build();
```

A missing constant only reflects that lag, and the string form lets you target the model regardless.